**The `<explanation>` and `<is_correct>` tags in the Claude Cookbook RAG evaluation**

The `<explanation>` and `<is_correct>` tags structured the judge's replies in the end-to-end evaluation of the Claude Cookbook guide "Retrieval augmented generation" (published July 2, 2024). In the recorded run, Claude 3 Haiku generated the answers and Claude 3.5 Sonnet judged them. For each question, the judge compared the Generated Answer with a reference called the Correct Answer. It wrote its reasoning inside `<explanation>` and a verdict of true or false inside `<is_correct>`. One verdict, with the reasoning shortened, looked like this:

```
<content>
<explanation>The Generated Answer is correct. ...</explanation>
<is_correct>true</is_correct>
</content>
```